# Decision Guide: `workos` or `workos-widgets`?

The WorkOS plugin in the Claude marketplace comes with two skills, named `workos` and `workos-widgets`. Each has a description that says which requests it is meant for, and those descriptions can be used to match a request to a skill.

**Is the request about a WorkOS Widget?** The `workos-widgets` skill is intended for a user who is implementing, embedding, or debugging one. Its description is specific about which widgets it means, and it names four:

1. User Management
2. User Profile
3. Admin Portal SSO Connection
4. Admin Portal Domain Verification

**Is the request about a docs URL, a term, or a dashboard field?** That is the stated use of the `workos` skill. The Sign-in endpoint and initiate_login_uri are among the examples that its description gives.

**Is the user beginning a new AuthKit setup?** The instruction for this case is in the `workos` skill's description, which says to start with `npx workos@latest install` and notes that the command needs no WorkOS account.

| Request | Matching skill |
|---|---|
| Embedding the User Profile widget | `workos-widgets` |
| Debugging the Admin Portal Domain Verification widget | `workos-widgets` |
| Implementing the User Management widget | `workos-widgets` |
| Asking about initiate_login_uri | `workos` |
| Asking for a WorkOS docs URL | `workos` |
| Starting a new AuthKit setup | `workos` |